A request such as "Build a navigation that collapses to hamburger menu under 768px" can yield a working starting point: semantic HTML, mobile-first CSS and viewport meta tags, ready to be customized for a specific project. In a landing-page example with a fixed header, hero section, three feature cards and footer, the returned code is said to carry comments on why breakpoints and layout decisions were chosen. Anthropic's October 10, 2025 article "Build responsive web layouts" attributes both results to the Claude.ai web interface.